A consultancy builds data-cleaning agents for three clients: one on Amazon EKS, one on Azure Kubernetes Service (AKS), and one on an in-house cluster. The developer was about to write each Helm configuration from scratch.

Self-hosted Claude Managed Agents covers these through the `platform` value in `cma-values.yaml`: `eks` for Amazon EKS, `aks` for AKS, and `generic` for any other non-GKE cluster.

```yaml
platform: eks
```

All three need the upstream Agent Sandbox controller with its extensions, plus a network plugin that enforces NetworkPolicy. Each also has its own node or runtime requirements.

Starting from scratch is unnecessary, since the release archive's `kubernetes/chart/examples/` folder holds a complete values file for each kind of cluster. One setting deserves a look before copying: the Amazon EKS example deletes a session's files after 7 idle days.